**`/roadmap-update`**

`/roadmap-update` is the roadmap planning command in Anthropic's Product Management plugin, part of the knowledge-work-plugins repository on GitHub. It can create a new product roadmap, update an existing one, or reprioritize it. Three formats are supported: Now/Next/Later, quarterly themes, and a format aligned to OKRs (objectives and key results). Dependency mapping is included with these formats.